**Annotated request: the link-status call, one piece at a time**

In Claude Platform OAuth linked billing (beta), an app's back end asks whether a customer is linked by fetching that customer's user profile, the `uprof_…` record the app owner created for them. The full cURL request is:

```bash
curl "https://api.anthropic.com/v1/user_profiles/uprof_01HV9Z?oauth_app_id=clid_01ABcDeFgHiJkLmNoPqRsTuV" \
  -H "authorization: Bearer $ANTHROPIC_AUTH_TOKEN" \
  -H "anthropic-version: 2026-10-21" \
  -H "anthropic-beta: user-profiles-search-2026-08-30"
```

**The path.** The endpoint is `GET /v1/user_profiles/{id}`, and `uprof_01HV9Z` stands for the customer's user profile ID.

**The query string.** `oauth_app_id` carries the app's client ID. The Anthropic SDK doesn't send this parameter, which explains why the request is plain HTTP.

**The bearer token.** The caller is the app's operator service account. Its access token comes from Workload Identity Federation, through a federation rule with the `workspace:developer` scope (the default scope). Set `ANTHROPIC_AUTH_TOKEN` only where cURL runs, since the SDK and CLI would pick it up and use it in place of federation.

**The remaining headers.** `anthropic-version` is `2026-10-21` here, and the beta header `user-profiles-search-2026-08-30` goes in `anthropic-beta`.

**The answer.** Read `connection_status.type`, which has three values:

- `connected` means a connection to this app is active. The Claude Console calls this **Linked**.
- `disconnected` means the profile was linked and its connections have since ended, shown as **Unlinked**.
- `not_connected` means the profile has never been linked to this app, shown as **Not linked**.

A connection, in these definitions, is the record that ties the customer's Claude organization to the user profile.